Claude Code for Enterprise is Anthropic's coding agent offering for organizations. Developers describe features in natural language, and Claude Code writes the code, creates tests and opens pull requests (PRs). It reads the entire codebase, which Anthropic says helps make legacy migrations and cross-file debugging easier to manage. An organization's admins set the agent's baseline permissions, and these managed rules take precedence over any rules that developers add on their own.